Not every authorization server sends an issuer identifier in its responses, and an operator of such a server may wonder whether upgraded Model Context Protocol (MCP) clients will begin refusing its logins for a missing `iss`. They will not, provided the server's metadata does not advertise `authorization_response_iss_parameter_supported`. The rejection of responses without `iss` is tied to that advertisement, and servers without it fall outside the change, according to SEP-2468, the MCP proposal created 2026-03-25.